When a Claude Managed Agents session has to use a particular version of an agent, the Go request sends the version number together with the agent ID. The plain `OfString` form of the session's `Agent` union carries only an ID, so pinning calls for the struct form:

```go
session, err := client.Beta.Sessions.New(ctx, anthropic.BetaSessionNewParams{
    Agent: anthropic.BetaSessionNewParamsAgentUnion{
        OfBetaManagedAgentsAgent: &anthropic.BetaManagedAgentsAgentParams{
            ID:      agent.ID,
            Version: anthropic.Int(agent.Version),
        },
    },
    EnvironmentID: environment.ID,
})
```

The variant is `OfBetaManagedAgentsAgent`, spelled with a trailing "s" (`OfBetaManagedAgentsAgents`) in Go SDK releases up to and including 2.16.0.